The Language Server Protocol is one source of inspiration for the Model Context Protocol (MCP). It standardizes how support for programming languages is added across a whole ecosystem of development tools. MCP, which takes some inspiration from it, does something similar in another field: it standardizes how additional context and tools are integrated into the ecosystem of AI applications.